**Q: New to Claude Academy here! What do I do in the Practice Articulation Workbook, and who are the standards supposed to be for?**

The Practice Articulation Workbook is an exercise in the Description and Discernment lesson of the course "AI Fluency for Creative Work". You begin by putting your own practice into words across three areas: what you make, how you make it, and how you work. Then you convert those descriptions into standards. The bar is that a peer could apply them to work that is not yours, so a standard that only you can interpret does not meet it. A calibration step against one of your older pieces closes the exercise.